**Q: Smallest valid `tools` value for Claude computer use today?**

A single entry with only a type, shown here in Python:

```python
tools=[{"type": "computer_toolset_20260801"}]
```

This is the computer toolset, the current way to let Claude work a desktop through screenshots, mouse and keyboard. It is generally available on the models and platforms that support it, and you send no beta header. Leave out `name`: the entry doesn't have one. Also leave out `display_width_px` and `display_height_px`, which belong to the earlier `computer_20251124` tool and are not part of the toolset. An optional `configs` map can be added if you want to turn individual member tools off, but all 17 are on without it.